Each job for a Claude Code hook maps to one of nine events. Validation or modification before a tool runs uses PreToolUse; feedback and logging afterward use PostToolUse. Context and validation on user input use UserPromptSubmit. A completeness check as the agent stops uses Stop, and task validation when a subagent is done uses SubagentStop. Context loading uses SessionStart, while cleanup and logging use SessionEnd. Preserving context before compaction uses PreCompact, and logging or reacting when the user is notified uses Notification. This mapping comes from the plugin-dev hook-development skill.